The `Anthropic` client sends a browser or computer toolset agent's requests to the Claude API. It is created as shown here in the Python and TypeScript SDKs, where both toolsets are in beta:

```python
from anthropic import Anthropic

client = Anthropic()
```

```typescript
import Anthropic from "@anthropic-ai/sdk";

const client = new Anthropic();
```

For any other supported platform, such as Amazon Bedrock or Microsoft Foundry, create that platform's SDK client in place of this one. Each platform's documentation page shows which client to create.